Ten days for international registered post, five for domestic certified mail and none for electronic notice: these are the delivery allowances applied unless a contract specifies its own. They go in the `transit_buffer_days` field of the register kept by renewal-tracker, a skill in Anthropic's claude-for-legal commercial-legal plugin. Because a reader may disagree with the allowance, the report prints it in a detail column beside `notice_method` and `cancel_by_effective`, the last business day on which notice is effective.